**Telling success, bad signatures and duplicate connections apart in Zoom RTMS**

An existing connection is reported in Zoom RTMS by two different numbers. If the app is already connected on signaling, the code is 8, named `STATUS_DUPLICATE_SIGNAL_REQUEST`. If it is already connected on media, the code is 16, named `STATUS_DUPLICATE_MEDIA_DATA_CONNECTION`. An invalid signature produces code 3, `STATUS_INVALID_SIGNATURE`, while success comes back as code 0, `STATUS_OK`. These values appear in the status code reference of the RTMS troubleshooting guide in the partner-built Zoom plugin.